**Decision guide: should your Claude Enterprise organization enable Auto?**

Auto is a beta model router for Claude Enterprise, announced by Anthropic on December 14, 2026. In the unified Claude experience, it chooses the model and the effort level each time a member starts a new chat. Admins at eligible organizations (not every organization is eligible) enable it under Organization settings > Models. Three questions help settle the decision.

**Do you rely on model or effort limits?** If your organization has restricted the use of Claude Haiku 5.5, Claude Sonnet 5.5 or Claude Opus 5.5, or capped their effort levels, enabling Auto overrides those limits in the unified Claude experience. An admin who wants those restrictions to stay in force should weigh this before switching the router on.

**Who should have Auto as their default?** Enabling it makes Auto the default, and there are two possible scopes: everyone in the organization, or selected custom roles. Choosing particular custom roles suits an admin who wants the router to be the default for only part of the organization.

**What do you expect to happen to spending?** No single answer holds everywhere. Under Auto, a chat costs the standard rate of the model that the router assigned to it. Whether an organization's bill changes, and by how much, therefore depends on which models its chats are routed to, and Anthropic states that the cost effect varies by organization.